Claude keeps telling a support team in Slack that refunds go through a vendor the company dropped in March. The team lead has been correcting it in every thread and wants the stale note gone.

The note sits in Claude Tag memory, the notes Claude saves for channels and workspaces. The quickest fix is to tell Claude in the channel to forget that entry.

An Owner can also delete a whole memory file. In the Claude Tag admin settings, open the workspace's page from the **Channels** tab, or a channel's page when that channel has memory of its own. Choose **View memory files** from the **⋯** menu if the menu lists it, pick a file, and select **Delete**. Deleting requires the Owner role.

A removed entry leaves what Claude reads and the memory files view, while earlier versions stay stored until that workspace's or channel's data is deleted.